Before approving a new tool for his engineering team, Tomasz wants to know how much ground it covers. Will it only run searches, or can it also register models and handle administrative chores?

For the GoodMem plugin in the Claude plugin marketplace, the answer is a set of 41 MCP tools, the operations that Claude can call on a user's behalf. They are grouped into 10 functional namespaces. Between them, the namespaces cover embedder management, memory spaces, semantic retrieval, LLM and reranker registration, OCR, and administration. An embedder turns text into vectors, a reranker reorders search results, and OCR reads text from images. Tomasz can therefore tell his team that GoodMem, which supplies memory infrastructure for AI agents, reaches from setting up models through searching to administration. The complete tool list is available through `/goodmem:mcp`.